The Executive Summary in the `/pre-meeting` template of Claude for Financial Advisors, Anthropic's plugin for advisor workflows, is two or three sentences that the advisor reads before the meeting. It states where the household stands, names the one or two things that will shape the conversation, and flags anything already awaiting a decision, such as an open client request or a commitment the advisor made. Two limits apply: it makes no suitability call, and it contains nothing that the later parts of the prep document don't support.